**Q: I know the Claude API for agents inside out. Can you give one concrete case where that knowledge would mislead me in Terraform?**

An agent's `tools` is the clearest case. In the Anthropic Terraform provider (beta), each entry is keyed by the tool's type:

```hcl
{ agent_toolset_20260401 = {} }
```

Here the type name `agent_toolset_20260401` is the key of the entry. Shapes in the provider can differ from Claude API request bodies, so a body that works against the API shouldn't be copied into HCL, Terraform's configuration language. Take the arguments from the resource's page on the Terraform Registry, or from `docs/resources/` in the `anthropics/terraform-provider-anthropic` repository on GitHub.